What should a parking-permit app expect from tidying its help-desk prompt? The developer is moving the bot from Claude Sonnet 4.6 to Claude Sonnet 5 and has to tell the product owner whether the cleanup will save money, improve answers, or both.

The closest measurement is Anthropic's support-desk evaluation, which covered this exact migration. From Claude Sonnet 4.6 to Claude Sonnet 5, auditing the prompts cut the cost per ticket, and accuracy stayed the same. The supported claim is therefore a lower bill at equal quality. The accuracy gain that the evaluation also found belonged to a different move, Claude Opus 4.8 to Claude Opus 5.

A prompt audit looks for text written for a different model. To run one, open Claude Code on the project and enter `/claude-api prompt-audit`. It reads the prompts and request code and proposes edits as a diff to review.